**A wrong, expired or revoked Agent Proxy key**

The Agent Proxy key belongs to Claude Code's self-hosted Agent Proxy, and Anthropic refuses it when it is wrong, expired, or revoked. The proxy's readiness endpoint, `/readyz`, then answers 503. The response depends on whether the key may have leaked. If it may have, follow the procedure for responding to a leaked Agent Proxy key. In any other case, replace the key and then restart the proxy.